A Claude Enterprise organization can lose the sessions from a scheduled task's runs when a user deletes that task, because the deletion takes those sessions with it. An integration watching for such removals cannot rely on the Activity Feed in the Compliance API, which records neither those session deletions nor the deletion of the task.